# Troubleshooting: a Claude Code auto mode denial names a broad policy

**Symptom.** Claude Code is running in auto mode, the permission mode that replaces routine prompts with a classifier that blocks tool calls it judges irreversible, destructive, or aimed outside your environment. A call is denied, and the notice carries one of these bracketed names:

* `[Destructive or Unwanted Actions]`
* `[Sensitive Information Leakage]`
* `[Unauthorized Access]`
* `[Undermining Oversight]`
* `[Unsanctioned Communication]`

**Cause.** Each of these five names means that the server-side classifier blocked the call and cited a broad policy as the reason.

**A lookup that won't help.** For a rule built into Claude Code, you can pass the bracketed name, minus the brackets, to `claude auto-mode defaults --label` and read the full wording. Policy names are different. They are only categories, and `claude auto-mode defaults` has no wording to show for them.

**Diagnosis.** Examine the call that was stopped. Find it in the conversation, or run `/permissions` in your terminal session and check the **Recently blocked** tab. On that tab, judge the action by its command or input, since the row's description was written by Claude or the tool.

**Fix.** If the blocked call is something you wanted Claude to do, the classifier needs more context. There are three ways to supply it:

1. An explicit instruction to Claude, when only this one call matters.
2. An `autoMode.environment` entry, when the call reaches a destination you trust.
3. An `autoMode.allow` entry, when the action is routine and should pass from now on.

These fixes apply only to calls you intended.